A Claude Code mod misbehaves, and the transcript shows nothing about it. What you need is a record of whether the mod's module was loaded or refused, whether any of its hooks failed, and whether Claude Code refused a result that a hook returned. Claude Code writes a line for each of those events in its debug log, which you can produce by starting a session from the shell with `claude --debug`.